**Q: Where does the work-product header on Renewal Watcher's output come from, and is there anything we should do about it first?**

The header text comes from the team's own playbook. In the Renewal Watcher managed-agent template in Anthropic's anthropics/claude-for-legal repository, `agent.yaml` contains what the README calls a headless append, which instructs the agent to prepend the playbook's work-product header. There is one step to take beforehand: the README says to verify the header language with your GC (general counsel) before turning this on. The check is one of the adaptation notes that the README asks teams to work through before trusting the agent's output on their workflow.